**The `c` key and the `Paste code here if prompted` prompt in Claude Code login**

The `c` key, pressed during Claude Code login, copies the login URL to the clipboard. It serves the case where the browser doesn't open automatically, and the user then pastes the URL into a browser. `Paste code here if prompted` is the terminal prompt that accepts a login code, which the browser may show after sign-in in place of redirecting back.